**Q: Which day-counting rules does the legal-clinic plugin remind students about, for weekends, holidays and service by mail?**

The California plausibility-band file in the legal-clinic plugin (Anthropic's claude-for-legal repository) says computation-of-time rules apply to every entry.

For California courts it lists three items from the Code of Civil Procedure (CCP). Section 12 excludes the first day and includes the last. Section 12a extends a deadline to the next court day if it falls on a weekend or holiday. Sections 1010.6 / 1013 cover service-method extensions for mail, fax and electronic service.

For federal courts it lists Federal Rule of Civil Procedure (FRCP) 6(a), covering calendar-day counting and the weekend/holiday extension, and FRCP 6(d), the 3-day mail extension where applicable. Local rules must always be confirmed as well.